A developer maintains a white-label knowledge assistant and keeps a reference table of the Claude Platform capabilities it uses, with each one's data handling status. She is replacing a home-made scheme, in which the prompt asks for bracketed document numbers and a regular expression turns them into links. The table has a HIPAA column to fill for the replacement.

The replacement is search results. Retrieved passages go in as `search_result` blocks with a source and title, and with `"citations": { "enabled": true }` in the Messages API, Claude attaches citations automatically, with no special prompting.

For the HIPAA column, the entry is "eligible": search results qualify for HIPAA readiness. The endpoint this covers is `/v1/messages` with a `search_results` source. The neighbouring zero data retention entry is also eligible, though that one carries a note that restrictions apply to Covered Models.